Where does a replay begin when a summarized and restarted Claude message thread returns a 404 error? It begins at the summary, since that is now the head of the client's copy of the conversation. Concretely, that is the `assistant` message carrying the `compaction` block from beta threshold compaction (the `compact_20260112` edit). In normal operation, the next request continues from the first response `id` of the newly created thread.